Anthropic's financial services guide to building autonomous AI agents treats realistic implementation timelines as critical for success. It contrasts financial institutions with other industries where teams can deploy and iterate quickly: financial institutions must navigate regulatory approvals, risk assessments and stakeholder alignment at each stage. The guide says that setting appropriate expectations upfront helps secure executive buy-in, allocate sufficient resources, and avoid the perception of failure when deployments take longer than anticipated.